The Leadfeeder plugin for Claude contains six skills, which together cover the work from first signal to saved account. They are Getting Started (`a-getting-started`), Daily Visitor Brief (`daily-visitor-brief`), Visitor Company Brief (`visitor-company-brief`), Find My Buyer (`find-my-buyer`), Outreach Companion (`outreach-companion`) and Add to Pipeline (`add-to-pipeline`). Leadfeeder itself is a service that shows which companies visit a user's website.